A scientist at a start-up worries that some designs will clump together in solution, and his workstation has no dedicated prediction software for it. The developability checks reference in Anthropic's Binder Gauntlet skill for de novo miniprotein binders offers a fallback. It computes sliding-window mean hydrophobicity (Kyte–Doolittle, window 5–7) and β-propensity, then flags windows that are high in both and not buried in the model. If Aggrescan3D, CamSol, TANGO/WALTZ or NetSolP is installed, and licensed where required, Claude is told to run it and say which tool was used. Otherwise the result is labelled "heuristic only". Licensing affects what he can add: the reference notes that TANGO, CamSol and NetMHCIIpan carry academic/commercial restrictions, while Aggrescan3D standalone and NetSolP are openly distributed.